**How to Install Pyright for the pyright-lsp Plugin in Claude Code**

The pyright-lsp plugin brings Pyright, a Python language server, to Claude Code, where it supplies static type checking and code intelligence. It is found in the `plugins` folder of `anthropics/claude-plugins-official`, Anthropic's plugin repository on GitHub. The installation instructions in the plugin's README cover Pyright itself, and the steps below follow them.

**Step 1: Check your file types.** The plugin supports files ending in `.py` and files ending in `.pyi`. Confirm that the code you want checked uses one of those two extensions.

**Step 2: Pick one installer.** The README presents npm, pip and pipx as alternatives, so a single command is enough.

To install Pyright globally through npm, run:

```bash
npm install -g pyright
```

If you prefer pip, the command is:

```bash
pip install pyright
```

The third route is pipx, which the README labels "recommended for CLI tools" (CLI stands for command-line interface):

```bash
pipx install pyright
```

**A caution that applies to every plugin in the repository.** Anthropic's top-level README for `anthropics/claude-plugins-official` tells users to make sure they trust a plugin before installing, updating or using it. Anthropic says that it does not control what MCP servers, files or other software are included in plugins, and that it cannot verify that they will work as intended or that they won't change.